**`server/discover` for learning supported versions**

`server/discover` is an RPC in SEP-2575, the Model Context Protocol (MCP) proposal created 2025-06-18, that a client MAY call first to learn which protocol versions a server supports before sending any other requests. It is an alternative to inline negotiation, in which the client sends its preferred version and retries if the server rejects it.

```ts
export interface DiscoverRequest extends Request {
  method: "server/discover";
  params?: {};
}
```

The result includes `supportedVersions: string[]`. SEP-2575 is a Final historical record, and the current MCP specification is authoritative.